**Q: Which Claude model does the cookbook's LlamaIndex multi-document recipe run on, and what's the model string?**

Claude Opus 5.5, with the identifier `claude-opus-5-5`. In the Claude Cookbook recipe "Multi-document agents" (published March 2, 2024), the Python code creates the LLM through LlamaIndex's Anthropic integration:

```python
from llama_index.llms.anthropic import Anthropic
llm = Anthropic(model="claude-opus-5-5")
```

The `Anthropic` class here is imported from `llama_index.llms.anthropic`, and the recipe installs `llama-index-llms-anthropic` beforehand. The resulting `llm` object is used twice afterward: it is assigned to LlamaIndex's `Settings.llm`, and it is passed as `llm=llm` when each per-document ReAct agent is built. The API key is set earlier in the `ANTHROPIC_API_KEY` environment variable.